Halfway through a session, a lab-automation app learns that a new scale has been plugged in. Nobody knew about the device when the request's tool list was written, and the engineer wants to give Claude a tool for it at that point in the conversation.

Under the `inline-tools-2026-09-15` beta of the Claude Messages API, a `tool_addition` block (the mid-conversation directive that makes a tool available) is not limited to tools declared in `tools`. Its `tool` may reference a tool defined earlier in `messages`, or be a `tool_definition` object whose `definition` holds any kind of entry that `tools` accepts.

```json
{
  "type": "tool_addition",
  "tool": {
    "type": "tool_definition",
    "definition": {
      "name": "read_scale",
      "input_schema": {"type": "object"}
    }
  }
}
```

If the inline definition is an `mcp_toolset`, the request also requires `mcp-client-2026-09-15` or a later MCP beta.